A `web_search_tool_result` block (`BetaWebSearchToolResultBlockParam`) in the Claude API's beta Messages endpoint (POST `/v1/messages`) carries the outcome of a web search. Its `tool_use_id` matches `^srvtoolu_[a-zA-Z0-9_]+$`. Its `content` is either an error object or an array of `web_search_result` items. Every item has `encrypted_content`, `title` and `url` strings, plus an optional `page_age`.

```json
{
  "type": "web_search_tool_result",
  "tool_use_id": "srvtoolu_01abc",
  "content": [{
    "type": "web_search_result",
    "encrypted_content": "...",
    "title": "Example",
    "url": "https://example.com"
  }]
}
```